**Limits on the web tools in Claude Managed Agents**

The web tools `web_search` and `web_fetch` in Claude Managed Agents (beta) execute on Anthropic's servers. Their limits are:

- the tool's own domain list
- your organization's web search and web fetch settings in the Claude Console
- the environment's allowed hosts, in a `limited` cloud environment

One further rule covers `web_fetch` alone: it opens only URLs that have already appeared in the session.